**Q: Where do I change the permission mode on a scheduled task in Claude Desktop on 3P?**

For a scheduled task in the Claude tab of Claude Desktop on third-party (3P), the setting is under **Permissions**, which you see when you create the task or edit it. You can choose **Auto** or **Manual** there, under two conditions:

* The choice is offered where the `autoModeEnabled` configuration key is `true` for your organization.
* **Auto** needs a model that supports it.

Say that your weekday 8:00 AM summary task started in **Auto** and you would prefer **Manual**. Edit the task and select **Manual** under **Permissions**. The same control moves a **Manual** task to **Auto** when its model supports that mode.